**Q: I added `--defer-shutdown-max-min` so my Claude Code self-hosted runner keeps serving sessions after a stop signal. Is the number in the "This runner needs up to" log line still the right grace period?**

Not by itself. The flag, which requires Claude Code v2.1.238 or later, delays the drain, meaning the runner's graceful shutdown. Your stop timeout, the time the supervisor waits after `SIGTERM` before killing the runner, must also cover the period before the drain starts.

With the flag set, the runner prints a larger number after its `This runner needs up to` startup line. Use at least that larger number for `terminationGracePeriodSeconds` on Kubernetes or `stop_grace_period` on Docker Compose. Self-hosted environments are in public beta on Team and Enterprise plans.